**New to Fragua Data Spain in Claude. Which part shows me how to ask it for things?**

That is the job of the get-started skill, one of two skills included in the Fragua Data Spain plugin from the Claude marketplace. It explains how to ask Fragua Data Spain for three kinds of information: Spanish real estate market data, listings and demographics. The plugin as a whole supplies Spanish real estate insights from Fragua by Atlas Real Estate Analytics. Its other skill, fragua-data-spain-governance, has a different role: it guides analyses such as valuations and comparables, while get-started deals with how to make requests.